A payload that is six minutes old should not pass verification as a Claude Managed Agents (beta) webhook, and neither should one with a wrong signature. Anthropic attaches `webhook-id`, `webhook-timestamp`, and `webhook-signature` headers to all deliveries. The SDKs, with C# as the one exception, include a helper that reports an error for a bad signature or for anything older than 5 minutes, and otherwise gives you the parsed event. That helper is `unwrap()`. Go developers call `Unwrap()`, and Rust developers call `verify()`.